Ninety days is the window and 50 activities is the cap when Claude reviews an organization's activity for an account plan. The aim is to judge the direction of engagement (growing, stable or declining), name the most active contacts and note the channels those contacts use. Both limits are set in step 3, engagement analysis, of the `generate-account-plan` command that ships with the Common Room plugin in Anthropic's knowledge-work-plugins repository.